Migrations that depend on what code means, and that call for context and judgment, were still done by hand at Spotify before the Claude Agent SDK was introduced. The reason, per Anthropic's Spotify case study, lay in how automation was written: engineers had to produce deterministic scripts based on regex patterns or on manipulating the abstract syntax tree (AST). Those scripts took specialized skill and mostly covered simple modifications. This was the limit of Fleet Management, the cross-repository change framework Spotify had introduced in 2022.